**Q: I remember the API key sitting in plain text in Claude Desktop's `configLibrary/` files. Is that still how it's stored?**

That memory matches older versions. Before Claude Desktop 4.4212.0, the files in the `configLibrary/` directory held the API key unencrypted. From 4.4212.0 on, where the app can use the device's secure storage, the key in those files is encrypted for the OS user account that saved it.

Don't copy those files to set up third-party inference on another device or account. There, the app shows the banner **Claude can’t read your saved key** and starts no sessions until the user enters the key and restarts the app. The **JSON config** export is a different file, and it holds the key in plain text.